A developer building an email agent for a tutoring business wants one to-do board shared by everyone and a scratch board for each chat session. He starts duplicating the board's definition file and hunting for a setting that marks one copy as shared.

Scope does not live in that file. In the UI State and Components Specification of the email-agent demo (anthropics/claude-agent-sdk-demos), a state ID is the unique identifier of a stored state instance, and it can carry a scope suffix such as `:global` or `:session:{id}` if needed. Actions and listeners, the code that updates state, determine the scope at runtime. The template definition, which describes the state's type and initial value, does not set it.

He keeps a single template, and his TypeScript action or listener picks the ID:

```typescript
const sharedId = "task_board:global";
const scratchId = `task_board:session:${id}`; // id of the session
```